**Humans and Claude compared: who does what in oncall-kit's example policy**

The fictional `ONCALL.md` for `#checkout-oncall`, found in `examples/run1-webshop` of Anthropic's anthropics/oncall-kit repository, divides on-call work between people and the Claude agent.

| Area | Humans and the company process | Claude under the policy |
|---|---|---|
| Severity levels, incident command, stakeholder communications | Stay with the company incident process, which the kit plugs into | Never runs an incident; never communicates to stakeholders beyond the channel |
| Declaring an incident | A person opens a thread beginning `🔴 INC:` | May propose that something deserves an incident; never declares one |
| Lifecycle states | Humans move all states | Does not move them |
| Mitigation | All of it is performed by humans | Never changes the state of a monitored system |
| Alert rules | A human installs them (the default mode) | Proposes paste-ready Grafana alert-rule YAML |

The declaring thread format matches the `incidents` binding in STACK.md, the file that the run's Discover phase produced. An incident exists only once a human has made that declaration.

The lifecycle has four states, written out in full in `templates/ONCALL.md`. An `active` or `stale` incident is open, and a `mitigated` or `resolved` one is closed. The example's Interview phase set two windows: a stale nudge after 24h of quiet, which requires three-leg evidence, and a handoff "zombie list" at 72h.

On Claude's side, the list of permitted outputs is closed. It consists of messages in the channel, entries in the log files `lessons.md`, `paging-log.md` and `eval/shadow-log.md`, updates to the weather canvas that the team opted into, proposed diffs as PRs, and pages.